`inferenceProvider` is the managed-configuration key that selects the inference backend for Claude Desktop on 3P, the third-party deployment of the desktop app. The app labels it "Inference provider" and places it in the Connection category. Setting this key activates third-party mode. It is an enum, available since version 1.2581.0, and its value must be one of eight strings: `gateway`, `anthropic`, `anthropicAws`, `bedrock`, `mantle`, `vertex`, `anthropicGoogleCloud` or `foundry`. The key also works with the Admin Console.